**Q: I've got my tools written up and I want Claude to use them only if it thinks they're needed. What does the call look like in Python?**

Pass your list of tool definitions as `tools` and set `tool_choice` to `{"type": "auto"}`. With the Anthropic Python SDK and Claude Haiku 5.5, the Messages API request is:

```python
from anthropic import Anthropic

client = Anthropic()
MODEL_NAME = "claude-haiku-5-5"

response = client.messages.create(
    model=MODEL_NAME,
    max_tokens=4096,
    tools=tools,
    tool_choice={"type": "auto"},
    messages=[{"role": "user", "content": query}],
)
```

Here `query` is the user's text. The `auto` option allows Claude to decide whether to call any of the provided tools, and it is also the default when working with tools. Because the choice belongs to the model, write a detailed prompt that explains when a tool call is appropriate and when it is not.